IP Legal's renewal tracking runs on a schedule by itself, weekly unless changed?

Right. The IP Legal plugin in the Claude marketplace includes `ip-renewal-watcher`, a scheduled agent whose default is to run weekly. On each run it reads the IP portfolio register, computes what is due, and posts a ranked deadline report. The report goes to the channel named in the plugin's configuration. This agent supports one of the plugin's listed jobs, tracking registrations and renewal deadlines.